**`$.settings.read()` in the Claude Code mods API**

`$.settings.read()` lets a Claude Code mod's hook read settings through the mods API, `$`. Called with no argument, it resolves to one object that holds the settings from all sources in use, merged by precedence. The object's top-level keys are those of a `settings.json` file, such as `permissions` and `hooks`. With `{ source }`, it resolves to that one source's settings instead, or to `{}` when the source holds no settings.

```javascript
const merged = await $.settings.read()
const policy = await $.settings.read({ source: 'policy' })
```